**Just attached a CSV to a live session and I'd like to double-check that it took. What can I call from Go?**

List the session's resources and look for the ID that `client.Beta.Sessions.Resources.Add` gave you. In the Anthropic Go SDK, `client.Beta.Sessions.Resources.List` takes the context, the Claude Managed Agents session ID and an `anthropic.BetaSessionResourceListParams{}`, which can be empty. The attached resources arrive in the `Data` field of the result, and every entry has an `ID` and a `Type`.

```go
listed, err := client.Beta.Sessions.Resources.List(ctx, session.ID, anthropic.BetaSessionResourceListParams{})
if err != nil {
    panic(err)
}
for _, entry := range listed.Data {
    fmt.Println(entry.ID, entry.Type)
}
```

Compare `entry.ID` with the `sesrsc_` ID of the resource you added.